**Taking a plugin out of the Claude directory and bringing it back**

Removing a published plugin from the Claude directory is done in the developer portal, with no email needed. After opening the plugin there, the developer uses either its menu or its **Settings** tab to choose **Delist plugin**. Should the developer later want the listing back, a request for the directory to restore it is sent by selecting **Relist plugin** on the **Settings** tab.